The tunnel certificate API, currently in beta, is how the setup component of a Claude Enterprise MCP tunnel stack adds a certificate authority (CA) to the tunnel. It does so with a setup token from an Owner. The setup component can create both the CA and the server certificate. That certificate is for the stack's proxy, `mcp-proxy`, which needs one issued by a CA that the tunnel trusts.